**House rules for a coding agent that upgrades the Anthropic SDK**

These rules are for an automated agent that has the claude-api skill installed and is asked to move a project to a new major version of an Anthropic SDK.

1. **Know what the task covers.** A major-version upgrade guide concerns the SDK package itself, as it goes from one major version to the next.

2. **Treat the repository's guide as the authoritative change list.** For Python, the step from 0.x to 1.x is such a crossing and includes breaking changes. They are recorded in `MIGRATION.md` on the `main` branch of `anthropics/anthropic-sdk-python`:

   ```
   https://github.com/anthropics/anthropic-sdk-python/blob/main/MIGRATION.md
   ```

3. **Use the skill's bundled file as the executable form.** The skill ships `{lang}/claude-api/sdk-upgrade.md`, where `{lang}` stands for the SDK language.

4. **Settle disagreements in favor of the repository.** If the bundled file says one thing and the guide on GitHub says another, follow the guide on GitHub.

5. **Attempt the fetch before giving up on it.** Current information is on platform.claude.com and in the Anthropic SDK repositories, while the skill's language-specific files are cached copies that may have fallen behind. Do not assume that the network is blocked.

6. **Be open about a failed fetch.** If the network is down or a URL has changed, continue with the cached files and note their cache date. Tell the user that the information may be outdated, and suggest a direct look at platform.claude.com or the GitHub repositories.